**`data_refreshed_at` in the Usage and Cost Analytics API**

`data_refreshed_at` is a timestamp included in every response from the Usage and Cost Analytics API (beta), which reports an organization's Claude token usage and cost. Usage after that moment is missing or partial, and earlier usage might be incomplete too. If no data is available for any part of the requested range, the field is `null` and `data` is empty. Refreshes typically happen within 4 hours of the underlying usage and can take up to 24 hours. Values can still change afterward, and no fixed date exists after which a month's values are final.